Productive, in the words of its listing on the Claude marketplace, is "the agency management platform that connects sales, projects, resourcing, time tracking, budgeting, and invoicing in one place." That description names six areas of agency work. The same listing offers a connector that gives Claude access to a user's workspace on the platform.